`BetaMessageAccumulator` is the Claude Java SDK accumulator to use with the beta messages client, `client.beta().messages()`. An accumulator builds the final message out of streaming events, which spares the developer from joining deltas manually. For streams opened through the non-beta `client.messages()`, the class for that job is `MessageAccumulator`; the beta class takes its place when the call goes through the beta path.